Ranking traffic flows by absolute size always puts the biggest steady flow on top, which says nothing about a spike. Growth against a pre-spike baseline is the ranking used instead, with the source→destination pair that carries the change placed first. Either ranked bars for the spike window or stacked areas over the window can show it. The rule is part of the ingress/egress graph spec in `references/charts.md` of the claude-tag-oncall plugin for @Claude Tag.